An MBA student has five years of forecast cash for a class project and needs to turn each year's figure into today's money. He would like one worked number to check his spreadsheet against.

Anthropic's dcf-model skill, in the model-builder plugin of the anthropics/financial-services repository on GitHub, gives both the rule and an example. For each projection year, the present value (PV) is unlevered free cash flow (FCF) multiplied by that year's discount factor. The illustrative Year 1 case uses a 10% WACC (weighted average cost of capital) and a period of 0.5, because the skill assumes that cash arrives mid-year:

```
PV of FCF = Unlevered FCF × Discount Factor

FCF = $1,000
WACC = 10%
Period = 0.5
Discount Factor = 1 / (1.10)^0.5 = 0.9535
PV = $1,000 × 0.9535 = $954
```

If his sheet returns about $954 for those inputs, his first-year discounting matches the skill's.